**Our Claude API calls feel slow. Should I just turn thinking off?**

It is an option, but treat it as the steepest capability trade among the latency levers on the Claude API. Thinking tokens are the reasoning a Claude model writes besides its visible answer. Turning thinking off removes those tokens, so the task usually finishes sooner. The price can be a large share of answer quality, and how many seconds you save depends on the model and the workload. Run your eval (your test set of tasks with known good outcomes) with thinking on and off, and put the time saved next to the quality lost before you decide to ship it.